Offline inference that recurs and can tolerate latency, run against a self-hosted generative language model in the 1B to 8B range on AWS, is a specific need. When the startup with that need has no dedicated machine learning platform team, the matching skill is `self-hosted-llm-batch-inference`, one of six included in the AWS Startups Solution Architecture plugin listed in the Claude marketplace.